`roots/list` is typically sent by a Model Context Protocol (MCP) server in two situations: when it needs to understand the file system structure, and when it needs to access specific locations that the client has permission to read from. The client responds with roots, meaning directories or files that the server can operate on. This request is deprecated as of protocol version 2026-07-28.